**I already ask Claude for help in chats whenever a problem comes up. What could I ask Claude Duet for that a chat wouldn't cover?**

You can ask for work that begins when something changes, before you've noticed it yourself. In a Claude chat, you have to be aware of a problem or an opportunity before you can request help with it, so the work is limited to what you happen to notice or choose to begin.

Claude Duet, a proactive agent, can keep checking your connected apps and the web. That allows a request tied to a change over time, such as checking a webinar's sign-up count every morning and working out what to try next if the number is low.